**What an event of type `system.message` does**

An event with `type: "system.message"` appends system-level context to a session in Claude Managed Agents (beta). The added context applies to the turn in progress and continues to apply on later turns. No separate request format exists for it: the client places it inside the `events` array of a SendEvents request, the same envelope that carries `user.message`. Model support is limited. Claude Sonnet 5 does not support the event, for instance, while Claude Opus 4.8 and later do. The `initial_events` list used at session creation does not accept `system.message`.